# Change request with reviewer notes: one more Docker Compose host for an MCP tunnel

**Request.** Add host B to a Claude Enterprise MCP tunnel. The tunnel currently has two installs of the tunnel stack: Docker Compose host A (the first host, set up first) and one Helm cluster with default values. Host B already runs a different tunnel's stack.

**Note 1: tunnel type.** Open the tunnel's page in claude.ai. If it shows a **Beta** badge or **Beta token**, or has no **Connect tokens** section, it is a research preview tunnel, and "Upgrading from research preview" must be read first. This tunnel shows none of those signs.

**Note 2: client count.** The cluster's `gateway.replicaCount` is at its default of 2, and host A is one more tunnel client. That already reaches the maximum of three across all installs. Lower the cluster's count to 1 and apply the change in that cluster to make room for host B.

**Note 3: directory name.** Host B's existing stack runs from `mcp-tunnel`. A second install under that name replaces the stack's containers and can overwrite its files, so pick another install name.

**Note 4: environment file.** Take all four values from host A's `.env`:

```bash
TUNNEL_ID=tnl_01...
TUNNEL_DOMAIN=abc123.tunnel.anthropic.com
PROXY_IMAGE=us-docker.pkg.dev/anthropic-public-registry/images/tunnel-gateway@<gateway-digest>
TUNNEL_CLIENT_IMAGE=us-docker.pkg.dev/anthropic-public-registry/images/tunnel-client@<client-digest>
```

**Note 5: ongoing work.** The request omits certificate upkeep. Following each renewal or new CA, update added hosts one at a time: copy `data/tls.crt` and `data/tls.key` from host A, apply owner `65532` and mode `0600`, delete any transfer copy, and create both containers again. The last action is required because a running proxy doesn't notice files swapped in by `mv` or `install`.

**Status.** Approved once notes 2, 3 and 5 are in the plan.